**Q: Someone mentioned "SEP-1686" in a thread about MCP. What is it, who wrote it, and was it ever accepted?**

SEP-1686 is a proposal for the Model Context Protocol (MCP) titled "Tasks". Surbhi Bansal and Luca Chang authored it, it was created on 2025-10-20, and it lists no sponsor. Its type is Standards Track, and its status is Final. The discussion lives in pull request #1686 of the `modelcontextprotocol/modelcontextprotocol` repository on GitHub.

The proposal aimed to improve MCP's support for task-based workflows by introducing a task primitive and a task ID for querying a task's state and results. Because it is Final, its text is preserved as a record of the design as accepted, and later protocol changes do not appear in it.